**I'm fairly new to the Claude Compliance API. I found the events for file uploads, but many of them have no session attached. Is my data broken?**

Nothing is broken. An upload via `POST /v1/files` is logged as `platform_file_uploaded`, which `GET /v1/compliance/activities` returns as a `PlatformFileUploaded` object. The `file_id` field, the tagged ID of the uploaded file, is a required string. The `session_id` field is different: it is optional and may be null, and it holds a tagged session ID for agent-api only. Write your parser so that it keys on `file_id` and accepts entries where `session_id` is missing or null.